How do you know that a Claude Enterprise MCP tunnel installed with Helm has reconnected to Anthropic after you deploy a new connect token? Watch the pods. The wait ends once every old pod is gone and every new one reports Ready, which is the status that signals a connection on Helm. This check applies whether you switched to a new Kubernetes Secret yourself or restarted the pods after a secrets tool wrote the token.